**`efs-2026-10-01`**

`efs-2026-10-01` is the `anthropic-beta` header value for Enterprise Frontier Safeguards (EFS, in beta) customer-owned storage requests. Who sends it depends on the request when you use an Anthropic SDK:

| Request | Who supplies the beta value |
| --- | --- |
| External Storage requests, such as registering a bucket | The SDK |
| Workspace requests that set `inference_data_privacy`, such as attach and detach | You, by passing it to the SDK |

Your credential and the `anthropic-version` header are sent by the SDK for you.